**Q: I'm the IT person building the maintenance CSV for Claude for Manufacturing. Which columns are mandatory?**

The plugin's spec requires six fields on every row. `work_order_id` is the CMMS's (maintenance system's) own ID, unchanged. `asset_id` matches the ID in the MES downtime export; if the two systems differ, include both columns. `asset_name` is the plant's name for the machine. `type` is `corrective`, `preventive` or `inspection`, mapped from the CMMS's own types and never blank. `status` is `open`, `in_progress` or `closed`. `opened_at` is a timestamp, and `closed_at` is needed once a work order closes.

The optional fields are `failure_mode`, `close_out_note` (verbatim free text that the `breakdown-diagnosis` skill mines), `parts_used` (format `part_no:qty;…`), `labor_hours` (decimal hours) and `pm_plan_id`.